**Q: I got a plugin error whose `plugin` is `inline[0]`, and none of my plugins has that name. How do I work out which one broke?**

`inline[0]` is a positional tag, not a plugin name. In the TypeScript Agent SDK, a `plugin_errors` entry on the init message (`SDKSystemMessage`) gets such a tag when a directory or archive from your `plugins` option itself fails to load, for example because the path doesn't exist or the manifest is invalid.

Match the entry to your option through its `path` field, which is present only for this kind of failure. The path is absolute: a relative path from your `plugins` option is resolved against the `cwd` option, so compare it with the resolved form. `SDKSystemMessage` declares `plugin_errors` in Agent SDK v0.3.283 or later.